**Moving a secret from the header to the body**

A service turns out to read its key from a JSON field, but the environment-variable credential in your Claude Managed Agents (beta) vault (credential store) substitutes the secret into headers only. No rebuild is needed. `POST` the credential with:

```json
{"injection_location": {"body": true}}
```

A running session picks this up on its next operation. The body is the broader exposure surface, so enable it only when the service needs it. Renaming the variable is another matter, since `secret_name` can change only through archive and recreate, while `injection_location` accepts updates.